**Q: Is it true that EvenUp has agents whose whole job is fixing its other agents?**

That's correct. At EvenUp, which builds an AI platform for personal injury law firms, the team of Principal Machine Learning Engineer Emre Yamangil used Claude to create a set of agents whose job is debugging the company's other agents. Anthropic's customer case study on EvenUp lists these debugging agents as one of two internal projects that Yamangil's team built with Claude. The second was an AI cost-and-forecasting system that steers EvenUp's model decisions. Yamangil said that neither project would ever have been staffed on its own.